Claude's bash tool is backed by a local shell session that the developer's application owns, while the code execution tool is backed by Anthropic's sandboxed container. These are two separate execution environments, and no state passes between them. When an application gives Claude both tools in the Claude API, it should prompt Claude to distinguish one environment from the other.